The built-in `gh api` is a command that Claude Code 2.1.288 added to cloud sessions whose image has no GitHub CLI. Version 2.1.290 changed how it treats hosts. A host other than github.com that is set in `GH_HOST` or `GH_REPO` is now refused, and the ways to reach such a host are `--hostname` or a full URL. Requests to other hosts are also noted on stderr.